**Q: Middleware in the Anthropic TypeScript SDK client: is it there? And can I log from it?**

Both are available. The client of the Anthropic TypeScript SDK gained middleware support in version 0.101.0, released on 2026-06-05. Logging followed four days later, when version 0.103.0 (2026-06-09) added `ctx.logger` for middleware.

The gap matters if you pin versions. Releases 0.101.0 and 0.102.0 support middleware but predate `ctx.logger`, so code that uses the logger needs 0.103.0 or later. Version 0.103.0 also shipped a ready-made middleware for client-side fallbacks, intended for API providers that do not support server-side fallbacks.